Four workspaces already exist at a landscape-design firm, and the developer of its internal plant-schedule assistant hopes one can take on Anthropic's safeguards. The firm has no Legacy Zero Data Retention (ZDR) arrangement.

Enterprise Frontier Safeguards (EFS), in beta on Claude Platform on AWS, calls for a new workspace regardless of how many there are. He creates it on the Workspaces page (https://platform.claude.com/settings/workspaces) and leaves the **Enterprise Frontier Safeguards** card unselected. The card needs the firm's bucket, and without Legacy ZDR the bucket is added after the workspace exists. He then keeps the assistant pointed away from the new workspace, sending it no requests until EFS has been turned on for it.